**How do I take a tag off a project? I was looking for a delete call.**

Use the update request and set the tag key to `null`, which is `None` in Python. This removes the `team` tag from a claude.ai project through the Admin API for Claude Enterprise project tags (beta), using the Python SDK:

```python
import anthropic

client = anthropic.Anthropic()

project_id = "claude_proj_01KGp4eZNug9ri4kE35RSppq"
project_tags = client.beta.organization.apps.projects.tags.update(
    project_id,
    tags={"team": None},
)
```

The response holds the tags that remain. Check two things before removing one. If the tag key (the category) or its value is archived, you can't set that tag again. Also, usage that occurs while the project has no value for the key stays untagged in reports.